**Providing Enterprise Frontier Safeguards on Bedrock to your own customers**

*We build a product on Claude through Amazon Bedrock, and we'd like our customers to get Enterprise Frontier Safeguards through us. I assume I just follow the normal Bedrock setup page, the same one I'd read for our internal use?*

No, your case has separate instructions. Anthropic's page "Enterprise Frontier Safeguards on Amazon Bedrock" covers using Enterprise Frontier Safeguards (EFS) yourself. A company that wants to offer EFS to its own customers should follow the guide titled "Offer Enterprise Frontier Safeguards on Amazon Bedrock" in its place. Choose by who the safeguards are for: your organization or your customers. EFS on Bedrock is in beta.